An event planner's in-house developer needs one thing printed at the end of a script: Claude's finished answer about venue availability, given after every lookup it asked for along the way. She has created a tool runner, the beta helper in the Claude SDKs that handles the exchange of tool calls and tool results, and wonders how to get the result out of it. In TypeScript she simply awaits the runner. The awaited value is the final assistant message, returned once all tool calls and results have settled. Its `content` is a list of blocks, so she prints the text ones. `venueTool` is her tool defined with `betaZodTool()`, and `client` is her SDK client.

```typescript
const runner = client.beta.messages.toolRunner({
  model: "claude-sonnet-5",
  max_tokens: 1024,
  messages: [{ role: "user", content: "Is the Harbor Hall free on Saturday?" }],
  tools: [venueTool],
});

const finalMessage = await runner;
for (const block of finalMessage.content) {
  if (block.type === "text") console.log(block.text);
}
```